**Seeing the screen after every group of actions**

A developer may want each group of desktop actions to close with a fresh view of the display, so that the outcome can be checked before work continues. The place to request this is the system prompt, with a sentence such as `End each group of actions with a screenshot so you can verify the result before continuing.` In Claude's computer use tool on the Claude API, such a group of calls in one turn is called a batch action, and the `computer_toolset_20260801` toolset delivers it as several `tool_use` blocks.